The legal team at a boatbuilding yard juggles supplier contracts, a warranty lawsuit heading to court and new emissions rules. They ask the yard's only developer whether one tool could help with all three, and whether anyone has built something similar that he could study.

Legal summarization with Claude covers that range. It is a use case for streamlining contract review, litigation prep and regulatory work, with the aims of saving time and ensuring accuracy in legal processes. Claude summarizes the documents, extracts key information and speeds up legal research.

For a model to follow, the Claude Cookbook has a summarization recipe showing an example legal summarization implementation: https://platform.claude.com/cookbook/capabilities-summarization-guide

The developer reads the recipe, then sits down with the lawyers to list the details wanted from each document type and to set success criteria before writing his own version.